**Citations for fetched documents are off by default**

Documents retrieved by the Claude API web fetch tool have citations disabled by default. The minimal definition below, for version `web_fetch_20250910` in the beta Messages endpoint, therefore leaves them off. A developer who wants to configure citations for fetched documents does so in the tool definition, through the optional parameter named `citations`, typed `BetaCitationsConfigParam`.

```json
{"type": "web_fetch_20250910", "name": "web_fetch"}
```